The simple rating scale in the competitive-brief skill, from Anthropic's product-management plugin, is the one the skill recommends for most feature comparisons. It has four levels. Strong means a market-leading capability with deep functionality that is well-executed. Adequate means a functional capability that gets the job done but is not differentiated. Weak means the capability exists but is limited, with significant gaps or poor execution. Absent means the product does not have the capability.